`client.Beta.Messages.New` is the Anthropic Go SDK method to call when a request includes the advisor tool. The advisor's param struct, `BetaAdvisorTool20260301Param`, is part of the beta namespace, which explains why the request goes through the beta client. This sets it apart from a non-beta tool param such as `CodeExecutionTool20260521Param`, which is used on `client.Messages.New`.